**Busy sibling threads hide a waiting call**

Forty threads of a dynamic workflow run are summarizing files, and one more has paused for a tool answer from your client. Claude Managed Agents (beta) keeps the session at `running` during this time and sends no `session.status_idle`, because other threads still have work in progress. A client that only reacts to a `requires_action` idle would leave that one thread waiting. Respond instead at the moment the tool-use event comes in, whether it is `agent.tool_use`, `agent.mcp_tool_use` or `agent.custom_tool_use`.